**A 400 from edited history and no control to set**

Some platforms that serve Claude models with preserved thinking, such as Sonnet 5.5 and later, may not expose the betas that control the check on replayed thinking blocks. There the opt-in measurement with `drop_block` is unavailable. When the check rejects a request with a 400, the app takes the thinking out and resends. It also records that removal and persists it, which matters because a stale block fails again on every later request that replays it. This procedure is called strip-and-retry.